A memory store and an agent are both altered outside your repository, and their files stay as they were. A file fingerprint can't reveal either edit, so `ant apply` (`ant` CLI 1.30.0 or later) checks against the Claude API resource. Agents and skills have their current version compared with the recorded one. Every other kind, the memory store included, is checked by its `updated_at` timestamp, kept in the `stamp` field of `claude-lock.json`. The fingerprint of what was last sent, which serves to spot local file edits, is the `hash` field.